`client.messages.stream` in the Claude API TypeScript SDK accepts a `thinking` object alongside `model`, `max_tokens` and `messages`. With `type: "adaptive"` and `display: "summarized"` in that object, the resulting stream carries both summaries of the model's thinking and the answer. On Claude Opus 5.6, used below, a summary shows up only once its thinking block finishes.

```typescript
const stream = client.messages.stream({
  model: "claude-opus-5-6",
  max_tokens: 64000,
  thinking: { type: "adaptive", display: "summarized" },
  messages: [{ role: "user", content: "Analyze this problem" }],
});
```